# Design note: keeping a large library of Agent Skills cheap in context

**Goal.** An organization wants its AI agent to have domain expertise in many areas. Agent Skills provide this by capturing specialized knowledge as reusable instructions and resources, so a legal review process, a data analysis pipeline and a set of presentation formatting rules can each become a skill. A skill is a folder whose required file, `SKILL.md`, carries the skill's metadata and instructions.

**Concern.** If every skill's full text were in context all the time, context use would climb with each area of expertise added.

**How the format handles it.** Agents load skills by progressive disclosure, moving through three stages in order: discovery, activation and execution. A skill's full instructions enter context only when a task calls for them. An agent can therefore have many skills available while the context footprint stays small.

**Layout decision.** Each skill in the library keeps its instructions in `SKILL.md` and places supporting material in the optional directories that the format allows:

- Executable code, such as a step of the data analysis pipeline, goes in `scripts/`.
- Documentation, such as background for the legal review process, goes in `references/`.
- Templates and resources, such as a slide template, go in `assets/`.

None of the three directories is required, so a skill that needs no code simply has no `scripts/`. A skill with material that fits none of them can include additional files or directories of its own.